The browser toolset class ships in the Python and TypeScript SDKs for the Claude API and is the recommended first step for browser use in those two languages. The SDK's tool runner can drive it, which spares the developer from processing each of Claude's browser calls by hand. Keep the two statuses apart: the class is in beta, whereas the underlying tool, `browser_toolset_20260801`, requires no beta header on the request.